For blockchain accounting workflows, ledger management and transaction analysis inside Claude Code, TRES Finance publishes an official plugin. Claude Code users can find it in the GitHub repository anthropics/claude-plugins-community, in the folder `tres-finance-plugin`. Among the skills bundled with this TRES Finance plugin is one for checking TRES wallet balances against DeBank, named `tres-asset-balance-validation`.